The owner of a gym chain's coaching chatbot wants every merge to update its Claude agents, with a person approving first. Her engineer worries about a loop, because the job ends by pushing a commit of its own.

A GitHub Actions workflow for `ant apply`, the `ant` CLI command (1.30.0 or later) that syncs Claude API resources with files, covers both concerns:

```yaml
on:
  push:
    branches: [main]
    paths-ignore: [claude-lock.json]

jobs:
  apply:
    runs-on: ubuntu-latest
    environment: agents-prod
    permissions:
      id-token: write
      contents: write
```

`claude-lock.json` is the lockfile holding resource IDs, and `paths-ignore` stops its commit from starting the workflow again. The `agents-prod` environment is protected in GitHub with required reviewers and limited to `main`. Two permissions are needed: `id-token: write` lets the job request the identity token used for Workload Identity Federation, and `contents: write` lets it push the lockfile commit.